Results from an async tool call may keep arriving after the Claude API has run compaction at a token threshold. Add each of those later results as a new block. The call that was running during compaction, along with its latest result, has to stay unchanged in `messages` (`Messages` for C# and Go). Editing or deleting that call later is one of the ways to trigger an error that includes `The block is bound to a different conversation`.